`.version-manifest.json` decides how changelogs work under the anthropic-sdk-rust `CLAUDE.md`. If it exists, every PR adds a changelog entry or carries the `skip-changelog` label, and CI fails it otherwise. An entry is a new file in `.changelog/` under any name, such as `close-socket.md`. Its first line is a Conventional Commits subject:

```
fix(client): close the socket on timeout
```

An optional body follows a blank line and can be any Markdown. A footer in the body has no effect, so only a `!` marks an entry as breaking. Release automation moves the entry into `CHANGELOG.md`, which isn't edited by hand.